**Where in the response is the tool call hiding?**

*Claude API, `claude-opus-5-6`. Looked for a separate top-level list of calls. Nothing.*

Look inside `content`. A call to a tool is a `tool_use` block in the `assistant` message, sitting beside the text that Claude generated:

```json
{
  "stop_reason": "tool_use",
  "role": "assistant",
  "content": [
    { "type": "text", "text": "I'll check the current weather in San Francisco for you." },
    {
      "type": "tool_use",
      "id": "toolu_01A09q90qw90lq917835lq9",
      "name": "get_weather",
      "input": { "location": "San Francisco, CA", "unit": "celsius" }
    }
  ]
}
```

Messages in the Claude API carry arrays of blocks, and those arrays hold `text`, `image`, `tool_use` and `tool_result` types. The assistant side has AI-generated content and `tool_use`, while the user side has your client content and `tool_result`. Walk through the array and check each block's `type`, since one response can include more than one `tool_use` block.